Ingrid, a researcher who writes analysis scripts, uses an editor that is built on VS Code but is neither VS Code nor Cursor. The two install links her labmates passed around are each meant for one of those editors, so she wonders where her copy comes from.

For other editors built on VS Code, the Claude Code extension is available from Open VSX, an extension marketplace, at this address:

```
https://open-vsx.org/extension/Anthropic/claude-code
```

Ingrid gets the extension there, then opens Claude Code and signs in to use the chat panel beside her scripts. Anthropic submits extensions for publication to the Open VSX Registry, but Open VSX, like every extension marketplace, is third-party software that Anthropic doesn't endorse, maintain, or audit.